To ask Claude about your organization's usage, start from your name in the lower-left corner after signing in to your Claude account. Clicking the name gives you the option "Analytics," and selecting it leads to a tab labeled "Analytics Chat." That tab is where you type usage questions. It is offered on the Enterprise plan to accounts that have access to the analytics dashboard.